**For the Pinecone plugin, I assume the API key has to be in my environment before I launch Claude Code, not after. True?**

True. The Pinecone plugin for Claude Code requires a Pinecone API key, and that key must be set as an environment variable before Claude Code is started. The variable's name is:

```
PINECONE_API_KEY
```

The order is to set the variable first and then start Claude Code. If you don't have a Pinecone account yet, the plugin's listing in the Claude marketplace says you can sign up for a free account at pinecone.io to get started.